The request body of Create Plugin Version (`POST /v1/organizations/plugins/{plugin_id}/versions`) in the Claude Plugins API is `multipart/form-data`, the same upload format used to create a Plugin. It holds the version's files, with each part named `files[]`, and an optional `release_notes` field.

```bash
-H 'Content-Type: multipart/form-data' \
-F 'files[]=@/path/to/file'
```

A part named plain `files`, without the brackets, is not read. Access is restricted to Claude Enterprise organizations, excluding Claude Console and HIPAA-readiness organizations.